**Forward-compatible handling of `product_surface`**

`product_surface` identifies the product, such as `cowork` or `claude_code`, that produced a session returned by the Compliance API to a Claude Enterprise organization. New product surfaces can ship after an integration is written. A handler should pass through any `product_surface` value that it does not recognize, and it should ignore fields that it does not expect. With both rules in place, the integration keeps working as new surfaces arrive.